**I've tuned prompt caching for a while. What mental model carries over to preserved thinking, and where does it break?**

The similar part is sensitivity to what comes earlier in the request. On Claude models with preserved thinking, such as Claude Sonnet 5.5 and Claude Opus 5.6, the prefix check compares each returned thinking block's prefix: `system`, `tools`, and every earlier message.

The consequence is where they differ. With prompt caching, a change only misses the cache. With the prefix check, a change makes the thinking after it invalid. Rewording a tool mid-conversation, for example, invalidates all the thinking already in that conversation. The request then fails the check, and depending on the model it might or might not be rejected with a 400 error.